**How to work out which data terms cover a browser use request**

Claude's browser use tool has two separate data handling statuses, one for zero data retention (ZDR) and one for HIPAA. These steps show how to read them for a given request.

1. **Confirm that the request is in scope.** The terms apply to `/v1/messages` requests that use the `browser` toolset. You declare that toolset with a single entry, without a `name`, in the `tools` array:

```json
{
  "tools": [
    {"type": "browser_toolset_20260801"}
  ]
}
```

2. **Identify where the work happens.** Browser use is a client-side tool, meaning your application executes each call against its own browser automation. Anthropic does not perform the browser actions, and it keeps no page content beyond standard API handling.

3. **List what you send back.** Screenshots, page text, and tab state that you return to Claude become part of your API request content. They follow the standard retention policy, or your ZDR arrangement if you have one. The browser session, downloads, and uploaded files stay in your environment.

4. **Read the ZDR status with its condition.** The browser use tool is eligible for zero data retention, and restrictions apply to Covered Models.

5. **Read the HIPAA status on its own.** The tool is not HIPAA eligible and falls outside HIPAA readiness, regardless of its ZDR eligibility.

6. **Do not use a successful response as a test.** Requests that include the browser use tool are not blocked, so a call that returns normally has not thereby become HIPAA-covered.